RelativityOne enables legal, compliance, and security teams to collect Claude Enterprise data directly through the Claude Compliance API. The collection covers conversation prompt and response data such as chats, uploaded files, and projects. RelativityOne automatically maps, preserves, and processes what it collects into a reviewable format, which includes normalization into Relativity Short Message Format (RSMF). Teams can analyze conversational evidence with full context while keeping the metadata and transparency required for defensibility.